A developer at a small bookkeeping firm runs an agent that processes receipts. One session produced odd results, and she wants to check which files and repositories were actually attached to it. Until now she has kept her own log of what she attached, and she no longer trusts that log.

The Claude API has a beta endpoint for this, List Session Resources. It returns the resources of one Managed Agents session, such as uploaded files and GitHub repositories, so she can read the answer from the API itself. The request is a GET with the session's ID in the path:

```
GET /v1/sessions/{session_id}/resources
```

The example call for this endpoint sends the beta header `anthropic-beta: managed-agents-2026-04-01`. The response holds the resources in an array named `data`.